# Worked Example: Two Developers and the Terms for the Claude API

Consider two people who both want to write code that calls the Claude API, Anthropic's programming interface to its Claude models.

Priya is a hobbyist. On weekends she is building a small tool that suggests recipes from whatever is left in her kitchen, and no employer or business is involved. Marcus is an engineer who is building a product feature on behalf of the company that employs him.

**Priya's first question: may she use the Claude API at all?** She may. Hobbyists and other individuals are welcome to use it, and having no company behind her does not shut her out.

**Her second question: what governs that use?** Priya notices that the relevant agreement is called the Commercial Terms of Service and guesses that it is meant for people like Marcus and not for her recipe tool. That guess is mistaken. Her use of the Claude API is subject to Anthropic's Commercial Terms of Service even though she is acting only for herself.

**Marcus's case.** As a representative of a company, Marcus also uses the Claude API under the Commercial Terms of Service.

**Result.** The weekend project and the company feature come under the same terms. Whether the user is an individual or represents a company makes no difference to the answer: Anthropic's Commercial Terms of Service cover use of the Claude API in both situations. Priya can go ahead with her recipe tool, and the terms she needs to read are the ones that apply to Marcus.